"Where do we set the allowed reasons?" A developer of a pub trivia question generator types this into the team chat while writing an internal wiki page. He expects that receiving records of Anthropic staff views comes with its own list of permitted purposes, different from before.

Access Transparency does not define those purposes. The reasons for which Anthropic personnel may access a customer's content are governed by the customer's agreement with Anthropic and by the Usage Policies at https://www.anthropic.com/legal/aup. They stay the same whether Access Transparency is enabled or not.

His wiki page should therefore point to those two documents for the question of why access is allowed. The feature answers a different question, which is what happened: each `anthropic_access` event on the Compliance API Activity Feed carries a `reason_code`, such as `safety_review` or `incident_response`, describing that particular human view.